`claude -p --resume` sends a follow-up prompt to an existing Claude Code session from a script. Pass the session ID, request JSON output, and capture the structured response. This example asks for a summary and reads the answer with `jq`:

```bash
claude -p --resume <session-id> --output-format json "summarize what we changed" | jq -r '.result'
```

If the session is a background session that is still running, a command line with `--output-format json` or piped output sends nothing, prints how to open or stop the session, and exits with status 1.